# Pre-launch checklist: a Monday exchange-rate report on Claude Managed Agents

This agent runs each Monday with nobody present. It installs a data library, calls a currency API, reads a seeded file of account codes and writes a CSV. Its environment, the sandbox for its tools, uses `limited` networking.

**Trigger**
- [ ] The job is set up as a deployment, through `deployments.create()` with `schedule` and `initial_events`.
- [ ] No application code kicks off individual sessions. Each firing of the schedule creates the session autonomously.

**Sandbox**
- [ ] `allow_package_managers: true` is set, which a job that installs packages needs under `limited` networking.

**Secret**
- [ ] The currency API key is stored as an `environment_variable` credential. The sandbox holds just a placeholder, and the real value is swapped in at egress, when the request leaves.

**Viability**

A config is viable when all of the following hold, checked against the job description one clause at a time.

- [ ] Every action has an enabled tool or MCP server. Installing, calling the API and writing the CSV use the prebuilt toolset. Should the job grow to "look up bank holidays online," `web_search` or `web_fetch` must be `enabled: true`; should it grow to "open a PR," it needs the GitHub MCP server.
- [ ] Every MCP server and repo mount has its credential. This job declares none.
- [ ] Every external host is reachable under the networking choice, so the currency API's host is in `allowed_hosts`.
- [ ] Every referenced file, repo or dataset is mounted, which here means the account codes file.
- [ ] "Done" can be checked: a CSV with a numeric rate for each currency.

Resolve any unticked box before creating the deployment.